A confidence below 0.6 is the point at which StockPilot's reorder-policy skill stops auto-ordering and escalates. The check depends on the forecast arriving intact as `{forecast_qty, confidence, flags}`, with neither confidence nor flags discarded, because both belong to the contract between the skills. One example has a 30-day promo forecast for SKU-0091 come back at confidence 0.41. The agent creates no PO, escalates through notify-templates with the flags, recommends about 2,100 as baseline and notes that uplift could be 2-3× and needs a human decision. The handoff rule and the example are in the workshop's `forecasting` skill.